**I've been babysitting Claude Code all afternoon, typing one instruction after another to keep it moving. A coworker mentioned something called /goal. Is it meant for exactly this problem?**

It is. The point of the `/goal` command in Claude Code is to let you step away from the session. You give it a completion condition, such as all tests passing, and Claude keeps looping toward that condition on its own, so you no longer need to continually instruct it. The work carries on across turns until the condition you stated is met.